# Questions and answers for Claude Code integrators: versions 2.1.144 and 2.1.145

These answers concern scripts, hooks, telemetry and SDK or headless runs built around Claude Code.

**Which span attributes identify an agent?**
They are `agent_id` and `parent_agent_id`, added in 2.1.145 to the `claude_code.tool` spans that Claude Code emits through OpenTelemetry (OTEL).

**Where do a background subagent's spans appear in a trace?**
After the trace-parenting fix in 2.1.145, they nest under the span of the Agent tool call that dispatched the subagent.

**What extra data do Stop and SubagentStop hooks receive?**
Their input includes `background_tasks` and `session_crons` fields as of 2.1.145.

**Can a status line show the current pull request?**
Version 2.1.145 added GitHub repo and PR information to the status line's JSON input. The information is included when it is detected.

**Did startup get faster for SDK and headless runs?**
Yes, in 2.1.144. The pre-wait for MCP servers used to block before the first turn and now overlaps startup. The changelog gives the gain as up to 2s with slow MCP servers.

**What happens if a stream stalls before any response arrives?**
The changelog describes these stalls as rare. Since 2.1.144, Claude Code retries streaming once, where it formerly fell back to a slower non-streaming request.

**Why are there fewer tool errors during search?**
Two 2.1.144 changes account for it. Exit code 1 meaning "no matches" from `egrep`, `fgrep`, `git grep` or `git diff` stopped being reported as a command failure. File views made with `head` or `tail` also began to satisfy the read-before-edit check.